After twenty years in the classroom, a chemistry teacher assumes that working with AI means starting over as a beginner in something technical. He has put off trying it for that reason.

The 4D Framework (Delegation, Description, Discernment, Diligence) in Claude Academy's AI Fluency for K-12 Educators course builds on skills he already has. Description, communicating effectively with AI, is very similar to lesson planning: defining outputs, steps and success criteria. Discernment, critically evaluating AI's work, is very similar to evaluating student work and curriculum materials. These skills transfer directly, with AI as a new collaborator. When he asks AI for help with a unit, he can spell out the product, the steps and what success looks like, then assess the result as he would a lab report or a new textbook chapter.